**Q: want faster token output from Claude. is there a setting, and do I need a header for it?**

Set `speed` to `"fast"` in the body of your Claude Messages API request. That turns on fast mode, which is inference with a high rate of output tokens per second. The only other value is `"standard"`, and the parameter is optional.

```json
{"speed": "fast"}
```

As for the header, it depends on the model. Some models need the `fast-mode-2026-02-01` beta header whenever `speed` is `"fast"`, and others don't, so check Anthropic's fast mode documentation for the model you're calling before you ship.